If Claude can still push to a GitHub repository from a Slack channel after an admin marked it read-only in Claude Tag, look for a second grant that applies to the same channel. A grant at **Read and write**, or an **Every repository in** selection that includes the repository, keeps it writable there. Write access from any applicable grant prevails, so the **Read-only** level holds only in channels where nothing else lets Claude write.